**Full paths required in helpers**

Relative file paths have to be replaced with full paths in certain helpers on third-party (3P) deployments of Claude Desktop. The reason dates to 2026-11-10, when v5.1231.0 made them begin in `System32` on Windows and in `/` on Linux and macOS. Four kinds set in managed configuration were affected, for reading and for writing files: environment helpers, headers helpers, client-secret helpers and credential helpers.